Devon, a systems administrator at a university lab, wants researchers to begin with a clean slate when their Claude Desktop installs move to the Enterprise Admin Console. He has been hunting through the console for the control that decides whether old sessions come along.

That control is the automatic import switch, which decides whether Claude Desktop copies users' earlier work on each device into the organization. To change it, Devon opens **Organization settings > Desktop 3P > Capabilities**, finds **Claude.ai data import**, clicks **Automatically import earlier third-party sessions**, and then clicks **Save changes**. The same steps turn it on or off; off skips the migration. He should set it before anyone signs in, and check it again after importing a configuration file, because such a file can flip automatic import either way.